When the media controls in a Zoom Video SDK app on iOS seem frozen, one thing to confirm is whether the camera and mic permission prompts were actually accepted. The order in which delegate callbacks occur also needs verifying, along with how the app moves between states. Both checks are listed for this symptom in "iOS Common Issues", the troubleshooting file of the Video SDK skill in the Zoom plugin (`partner-built/zoom-plugin` in the anthropics/knowledge-work-plugins repository).